**Getting self-hosted sessions to push their work**

To have Claude prompted to commit and push in every session of a Claude Code self-hosted environment, a public beta on Team and Enterprise plans, configure the runner host in two places. First, `~/.claude/settings.json` gets a `Stop` hook, which fires after Claude responds; the runner copies that file's settings into each session:

```json
{"hooks":{"Stop":[{"hooks":[{"type":"command","timeout":10,"command":"\"$CLAUDE_CONFIG_DIR/hooks/stop-hook-nudge.sh\""}]}]}}
```

Second, the hook needs a script that prints `{"decision":"block","reason":"..."}` to nudge Claude or prints nothing to allow the stop. The reference script goes on the host as an executable file at `~/.claude/hooks/stop-hook-nudge.sh`.